**I'm signed in as Admin on Claude Platform on AWS, but the Rate limits page only offers "Contact sales". A colleague sees "Request higher limits". There's no error at all. What am I missing?**

Most likely you lack an IAM permission. **Request higher limits** passes through the AWS gateway, where IAM actions govern access, so the Claude Console Admin role isn't sufficient. The IAM principal you sign in with needs two actions:

- `aws-external-anthropic:ListAccountRateLimitIncreaseRequests` makes the button visible. If it's missing, the page displays **Contact sales** and gives no error message, which matches your symptom.
- `aws-external-anthropic:CreateAccountRateLimitIncreaseRequest` lets you submit. If it's missing, the form shows an error when you send the request.

Get both granted so that the submission works once the button appears.